**One Claude response held two bash calls. I ran the first, posted its result, then posted the second result as another message. Right approach?**

Batch them instead. When a Claude API response contains several `tool_use` blocks for the bash tool, your application runs the commands one at a time, in the order that they appear, inside the same bash session. It then returns every `tool_result` block together in a single `user` message. Order and session matter because state persists between commands: with `cd reports` followed by `ls`, the second command depends on the directory change that the first one made. For your case, execute both commands, collect both outputs, and send one `user` message that holds the two results.